**Q: If I tell Claude to keep answers short and casual and it complies, isn't that just sycophancy too?**

No. Anthropic wants AI models such as Claude to adapt to your needs. Ask for a casual tone and the model should write casually rather than insist on formal language. Say "I prefer concise answers" and it should respect that preference. Request beginner-level explanations while learning a subject and it should meet you at that level. Where Anthropic draws the line is at facts and wellbeing: those should not shift to suit you. Sycophancy means telling you what you want to hear instead of what is true or helpful, and following a style request is not that.